**Capping how many vault credentials Terraform fetches**

A value of 0 does not mean "fetch nothing" when limiting a vault credential listing in the Anthropic Terraform provider (public beta); it means fetch everything, exactly as if no limit had been written. To stop at a given count, a configuration gives that count as the maximum. The optional Number argument that carries it on the `anthropic_beta_vault_credentials` data source is `max_items`.

```hcl
data "anthropic_beta_vault_credentials" "all" {
  vault_id  = var.vault_id
  max_items = 0 # same as unset: all items are fetched
}
```